A game studio runs Claude Code sessions on its own build machines. Claude sometimes starts a long asset bake and then has nothing further to do, so the session sits idle while the bake continues. The infrastructure lead has been sending filler messages to keep such sessions around.

Claude Code 2.1.311, released October 26, 2026, added two options to `self-hosted-runner` for this case: `--hold-idle-file` and `--max-hold-min`. They were introduced to keep an idle session while the host reports processes that the session left running. The hold depends on that report, so the studio's machine has to be the one saying the bake is still in progress. The lead passes `--hold-idle-file` and `--max-hold-min` to `self-hosted-runner` on version 2.1.311 or later and drops the filler messages.